The developer of a knitting-pattern converter writes an error handler that retries every failed request three times. One call keeps failing on every attempt with HTTP 403, while other calls from the same backend succeed.

The app uses Claude Models on Google Cloud (Anthropic managed), where access is controlled by Google Cloud IAM. The Google Cloud service behind it is `claude.googleapis.com`, and each API route requires one permission from that service. When the caller lacks the permission for a route, Google Cloud answers with HTTP 403. A caller can therefore reach some routes and be refused on others.

The useful move is to match the failing route to its permission. If `POST /v1/messages/batches` is the call being refused, the needed permission is `messageBatches.create`. She grants a role that includes it, `roles/claude.user` or `roles/claude.admin`, on the Google Cloud project, and sends the request again.